Support staff at a hotel group juggle several guest conversations at once, and the helper app on their screens has to follow whichever one is active. Meanwhile, marketing wants the same chatbot flow on the website and in the phone apps. One developer, Leila, owns both requests.

The partner-built Zoom plugin in Anthropic's knowledge-work-plugins repository covers each in its `zoom-general` skill. The first request matches Contact Center App Lifecycle and Context Switching: Zoom Contact Center apps that handle engagement events and multi-engagement state. It needs `contact-center` plus `zoom-apps-sdk`.

The second matches Virtual Agent Campaign Web and Mobile Wrapper, which delivers one campaign-driven bot flow across web and native mobile wrappers. It needs `virtual-agent` plus `contact-center`. The `contact-center` skill is common to both. Leila reads `use-cases/contact-center-app-lifecycle-and-context-switching.md` first and `use-cases/virtual-agent-campaign-web-mobile-wrapper.md` next.